**My understanding is that "Agentic SOAR" differs from the playbook automation we already run because it can handle situations nobody scripted. Is that accurate?**

Yes, that matches how Anthropic's Zero Trust for AI agents guide uses the term. It presents Agentic SOAR as the next generation of Security Orchestration, Automation, and Response (SOAR) platforms, which coordinate security tools and automate repetitive response work. What the agentic version adds is adaptive capability that responds to novel situations. The guide says this gives flexibility beyond existing playbooks and the adaptability to address malicious AI-driven attacks directly, within seconds.